**Worked example: reading "error 5" from the Zoom Windows Meeting SDK**

A developer's log shows only the number 5. In the Zoom plugin's troubleshooting guide for SDK v6.7.2.26830 (`anthropics/knowledge-work-plugins`), that number appears in several tables, so the developer first asks which operation produced it.

**If it came from login,** 5 is `LoginFail_SDKNeedUpdate`, an unsupported SDK version. Its neighbours are 0 `LoginFail_None` (initial status), 1 `LoginFail_EmailLoginDisable` (email login disabled), 2 `LoginFail_UserNotExist`, 3 `LoginFail_WrongPassword`, 4 `LoginFail_AccountLocked` and 6 `LoginFail_TooManyFailedAttempts`.

**If it came from a breakout room (BO) operation,** 5 is `BOControllerError_UPLOAD_FAIL`, meaning the BO list upload failed. That family begins with 0 `BOControllerError_NULL_POINTER`, a null BO controller with the SDK not initialized. It continues with 1 `BOControllerError_WRONG_CURRENT_STATUS`, 2 `BOControllerError_TOKEN_NOT_READY`, 3 `BOControllerError_NO_PRIVILEGE` and 4 `BOControllerError_BO_LIST_IS_UPLOADING`. It ends with 6 `BOControllerError_NO_ONE_HAS_BEEN_ASSIGNED`, for no user assigned to a BO, and 100 `BOControllerError_UNKNOWN`.

**If it came from a phone call,** 5 is `PhoneFailedReason_No_Answer`. The lower codes are 0 `PhoneFailedReason_None` (initial status), 1 `PhoneFailedReason_Busy` (telephone service busy), 2 `PhoneFailedReason_Not_Available`, 3 `PhoneFailedReason_User_Hangup` and 4 `PhoneFailedReason_Other_Fail`.

**If it is a general network or server error,** 5 means a data connection could not be created, and the network connection should be checked.

Suppose the developer finds that the app had just placed a phone call. The code then means that nobody answered.